Collecting runner and orchestrator metrics on Kubernetes for a Claude Code self-hosted environment (public beta, Team and Enterprise plans) takes a single resource. Give each pod, including orchestrator pods and on-demand runner Jobs, the label `app.kubernetes.io/part-of: claude-code-self-hosted-runner` and a containerPort named `health`; pods that lack them aren't scraped. The resource is a Prometheus Operator `PodMonitor` with `apiVersion: monitoring.coreos.com/v1`. Its own namespace and the `claude-runners` namespace in the `spec` below are examples to change for your cluster.

```yaml
spec:
  namespaceSelector:
    matchNames:
      - claude-runners
  selector:
    matchExpressions:
      - key: app.kubernetes.io/part-of
        operator: In
        values: [claude-code-self-hosted-runner]
  podMetricsEndpoints:
    - port: health
      path: /metrics
      interval: 30s
```